# Comparing three Claude Code settings that stop mods

Administrators have three managed controls of increasing breadth for stopping mods, the plugins that run code inside Claude Code.

| Control | Users' own mods | Organization's mods | Hooks in settings files |
| :- | :- | :- | :- |
| `allowManagedModsOnly` | Refused | Run | Keep working |
| `allowManagedHooksOnly` | Don't load | Load | Users' own are blocked |
| `disableAllHooks` | Stopped | Stopped | All off, managed ones included |

`allowManagedModsOnly` is the narrowest. It is an option on the built-in guard, a policy mod that loads ahead of users' mods:

```json
{
  "pluginConfigs": {
    "cc-plugin-sec-default@builtin": {
      "options": {
        "allowManagedModsOnly": true
      }
    }
  }
}
```

Users keep their status lines and `/goal` under it. The option serves two policies. Paired with mods installed so that they count as the organization's, it means only those mods run. If no plugin containing a mod is enabled in managed settings, no installed mod runs at all and settings hooks carry on as before.

`disableAllHooks` set to `true` is the widest and costs the administrator enforcement too, because a `PreToolUse` hook in managed settings ceases to block anything. It also ends custom status lines and `/goal`.

None of the three reaches the mods that ship inside Claude Code, such as `AGENTS.md` support, and neither does `disableSideloadFlags`. Turning off a built-in mod takes that mod's own switch.

Whichever control is chosen, an affected user can find the explanation in their debug log, where each of the three has refusal lines.